**My Claude Managed Agents tool call is paused on "ask". How does a C# client respond?**

*Under the `auto` permission policy the agent sometimes stops at a tool call and waits. What do I send back?*

Send a `BetaManagedAgentsUserToolConfirmationEventParams` with the call's ID in `ToolUseID` and a `Result` of "allow" or "deny". This applies to `BetaManagedAgentsAgentToolUseEvent` and to `BetaManagedAgentsAgentMcpToolUseEvent`, the event for MCP server tools, which also carries `McpServerName`.

```csharp
Task Send(BetaManagedAgentsEventParams e) =>
    client.Beta.Sessions.Events.Send(session.ID, new() { Events = [e] });
Task Confirm(string id, bool allowed) =>
    Send(new BetaManagedAgentsUserToolConfirmationEventParams { ToolUseID = id, Result = allowed ? "allow" : "deny" });

// For each stream event e:
string? permission = e.EvaluatedPermission?.Raw();
switch (e.Value)
{
    case BetaManagedAgentsAgentToolUseEvent call when permission == "ask":
        await Confirm(call.ID, Approve(call.Name, call.Input));
        break;
    case BetaManagedAgentsAgentMcpToolUseEvent call when permission == "ask":
        await Confirm(call.ID, Approve($"{call.McpServerName}/{call.Name}", call.Input));
        break;
}
```

`Approve` is your own function returning a `bool`. The API is in beta.